**Q: Who does an agency contract with to get Claude for Government, and where does a new customer begin?**

The contract is with Anthropic. For Claude for Government, Anthropic remains the contracted and billing party, so agencies don't need a separate cloud-provider relationship to get started. New customers can request access at claude.com/solutions/government. Anthropic gave these details on July 7, 2026, saying that Claude for Government was available in beta starting that day, in the same announcement that brought Claude Code and Claude Cowork to Claude for Government Desktop in public beta.